Every time a traffic rule changes, Grace's inventory script appends the newly reported domains to the ones it already stored. The infrastructure engineer now sees domains in her list that were removed weeks ago.

The script misreads the Claude Compliance API's `ccr_agent_proxy_rule_updated` activity, available from `GET /v1/compliance/activities`. It records an update to an agent proxy rule, which decides what happens to a session's matching outbound requests. An update replaces everything the rule matches and does, so `hosts` holds the rule's host name patterns after the update and is not a diff. Grace should overwrite her stored list.

Two details affect comparison. The patterns come in canonical form: lowercase, with internationalized names in their ASCII encoding. Also, `hosts` includes at most 100 entries, and `hosts_truncated` indicates when the configured set is larger, in which case the list is partial.